**Q: What does corporate-legal's setup learn from my written consents, and where is it saved?**

The cold-start-interview skill, which configures the corporate-legal plugin in Anthropic's claude-for-legal repository, tells Claude to extract five elements from your consents repository or from the prior consents you upload as samples. They are the house resolution language in its exact phrasing, the recital structure (the depth and style of WHEREAS / NOW, THEREFORE), the authorisation language delegating to officers at the end, counterparts and electronic signature language if present, and the signature block format.

These are written to `**Consents repository:**` and `**Consent format:**` under `## Board & Secretary` in the plugin config, `~/.claude/plugins/config/claude-for-legal/corporate-legal/CLAUDE.md`.